If your editor is Cursor, or another editor built on VS Code, you can still have a Claude chat panel beside your files. VS Code itself is not the only place it can be installed. What you add to Cursor or a similar editor is the Claude Code extension, the same one recommended for using Claude Code in VS Code.